**Q: How does `/ip-legal:clearance` know whether I'm a lawyer and which countries I care about? I never told it in the prompt.**

It reads your practice profile first. Before running, the trademark `clearance` skill in the IP Counsel plugin of anthropics/claude-for-legal loads this file:

```
~/.claude/plugins/config/claude-for-legal/ip-legal/CLAUDE.md
```

From it the skill pulls four things. Your role, lawyer or non-lawyer, changes the work-product header and the non-lawyer gate. The "registered in" and "enforce where" entries supply default jurisdictions when you don't specify any. The available integrations (CourtListener, Solve Intelligence, Descrybe) determine which searches can run, what the fallback is and what gets attributed. The last item is the decision posture on subjective legal calls; this skill never concludes "not confusingly similar."